Claude Managed Agents is an Anthropic product for building and deploying cloud-hosted agents at scale. Anthropic announced it on April 8, 2026, in an article titled "Claude Managed Agents: get to production 10x faster." On that date the product became available in public beta on the Claude Platform. Anthropic presented it as a new suite of composable APIs that combines an agent harness tuned for performance with production infrastructure.